**Writing a design system without the drafting skill**

Someone who prefers to define a brand for Claude by hand in Claude Desktop on third-party (3P) writes the brand in words, its exact values, and a stylesheet with those values. These become `README.md`, `tokens.json`, and `tokens.css`, the files of a design system (version 5.11492.0 or later) that the **draft-design-system** skill would otherwise draft. Accepted color formats are hex, `rgb()`, `hsl()`, and `oklch()`. No name may repeat in `tokens.json`, and the file keeps the defined layout of `version`, `color`, `type`, `spacing`, and `radius`.

```json
{ "name": "surface", "value": "#ffffff", "usage": "Page background." }
```